A small data team wants to trial Claude for two weeks, and its administrator would like colleagues to open the app and start without any login step. She asks what they would see on day one and how often they would be interrupted.

For a proof of concept or a single team, Claude Desktop on third-party inference (3P) with Amazon Bedrock offers bearer token authentication through `inferenceBedrockBearerToken`, a long-lived shared key distributed in the managed profile. At first launch, the app displays a welcome screen, and the user clicks its button to continue. Users never re-authenticate until the administrator rotates the key in the managed profile. The approach is the simplest way to start, but it gives no per-user CloudTrail identity and is not recommended for a broad rollout.